If a trial uses more than one laboratory, its protocol should say which evaluations or assays each one performs. For every laboratory test or research assay it should also give the specimen type and estimated volume. Specimen preparation, handling, storage and shipment get only a brief explanation in the protocol, because the detail belongs in the study's separate MOP document. These points apply to both laboratory evaluations and special assays in Section 8.1 of the FDA clinical protocol template that accompanies the clinical-trial-protocol skill in the anthropics/healthcare repository.